A developer of a podcast transcript summarizer has a Claude Platform workspace whose safety data is written to her company's own bucket. She wants that data encrypted with a key she manages, but she assumes that a zero data retention (ZDR) workspace can never take a key.

Her workspace uses Enterprise Frontier Safeguards (EFS), a beta offering, and it can take one. On Claude Platform, a customer-managed encryption key (CMEK) can be attached to a workspace that uses EFS, even though EFS is ZDR. The key has something to protect there: the workspace's Sealed Safety Data, which goes to customer-owned storage.

With the key attached, Anthropic encrypts the Sealed Safety Data under her key before writing it to her bucket. The incompatibility she had in mind concerns legacy zero data retention (Legacy ZDR), which can't share a workspace with CMEK.